**My report is uploaded and I have its ID. What's the missing step before a managed agent can work on it?** I'm on the C# SDK with Claude Managed Agents (beta), and `meta` holds the result of my upload.

The remaining step is to mount the file when the session is created. `client.Beta.Sessions.Create` accepts a `Resources` list, and a `BetaManagedAgentsFileResourceParams` entry in that list names one uploaded file through `FileID`:

```csharp
using Anthropic.Models.Beta.Sessions;

var session = await client.Beta.Sessions.Create(new()
{
    Agent = agent.ID,
    EnvironmentID = environment.ID,
    Resources = [new BetaManagedAgentsFileResourceParams { FileID = meta.ID }],
});
```

The file identified by `meta.ID` is then mounted in that session. Add `Resources` when the job needs an uploaded file; the agent and environment IDs are passed as usual.